**"Edit name" on a Claude Academy completion badge**

"Edit name" changes the name printed on a Claude Academy completion badge, the award for passing a course's quizzes. To reach the option, open the badge on the Your learning page. It can be used at any time. The badge's public verification link does not change with a rename, so every place where that link has already been shared continues to work.